The author of a code-review agent writes "you have limited steps left" into the conversation and also aborts the loop in code at a fixed count. She wonders whether the two are redundant.

They are the two kinds of limit on a Claude API task. A **stop** is enforced from outside the model, by the application code or by the API, and the model can't see it. A **signal** is a count the model can see and pace itself to, and nothing enforces it. Her abort is a stop; her message is a signal.

| Counts | Stop | Signal |
|---|---|---|
| Tokens | `max_tokens` | A task budget |
| Calls | A cap on calls per task | A last-call message |
| Seconds | A task timeout | Elapsed time shown to the model |

Keeping both is right: the message lets the model wrap up, and the abort holds regardless.